Every quarter, a sales operations analyst named Tomasz builds three presentations by copying and pasting: one from a memo, one from CRM figures and one from last quarter's board slides. Claude Slides, which creates decks in a conversation with Claude, can work from each of those starting points.

- **A document or notes:** "Turn the attached strategy memo into a 10-slide deck for Thursday's leadership review."
- **Numbers in a connected tool:** "Pull Q3 revenue, new customers and churn for my accounts from our CRM and make a quarterly review deck for regional leadership."
- **An existing deck:** "Use last quarter's board update (attached) as the pattern and rebuild it with the Q3 numbers in this spreadsheet."

Tomasz can add instructions too, such as one chart per slide, or a flag on any slide where the story changed direction. He should check the figures against his material before presenting.